**Imports for Managed Agents vault credential code in Java**

Java code that adds or rotates a credential in a Claude Managed Agents vault (the store for MCP server credentials) draws on six classes from the Anthropic Java SDK's beta API. Adding one uses `CredentialCreateParams`, `BetaManagedAgentsMcpOAuthCreateParams` and `BetaManagedAgentsMcpOAuthRefreshParams`. Rotating one uses `CredentialUpdateParams`, `BetaManagedAgentsMcpOAuthUpdateParams` and `BetaManagedAgentsMcpOAuthRefreshUpdateParams`. All six are imported from `com.anthropic.models.beta.vaults.credentials`, whereas `VaultCreateParams` is one level up.

```java
import com.anthropic.models.beta.vaults.VaultCreateParams;
import com.anthropic.models.beta.vaults.credentials.CredentialCreateParams;
import com.anthropic.models.beta.vaults.credentials.CredentialUpdateParams;
```